**Reference Notes: The Order of Organization Lists**

List endpoints in the Claude beta API do not all sort the same way. Four organization lists show three different orderings.

**Newest first.** The workspace list of a telemetry destination (an OpenTelemetry destination registered for the organization) comes back with its newest entry at the top from `GET /v1/organizations/telemetry_destinations/{destination_id}/workspaces`. Entries join that list through `POST` and leave it through `DELETE` on `/v1/organizations/telemetry_destinations/{destination_id}/workspaces/{workspace_id}`, one workspace per call. Project tag keys follow the same newest-first pattern at `GET /v1/organizations/apps/project_tag_keys`. To fetch one key directly, archived or not, use `GET /v1/organizations/apps/project_tag_keys/{project_tag_key_id}`.

**By lower-case form.** The values on a tag key's list are ordered by their lower-case form when read with `GET /v1/organizations/apps/project_tag_keys/{project_tag_key_id}/values`. A `POST` to that path adds a value. Adding one that is already present returns it unchanged, and an archived value is not revived by being added again, so the response's `archived_at` field should be checked.

**By precedence.** `GET /v1/organizations/claude_code/managed_settings/rbac_groups` returns the RBAC (role-based access control) Groups that have Claude Code managed settings, starting with the group of highest precedence.

The first item therefore means something different in each case: the latest workspace entry, the newest tag key, the value that sorts first in lower case, or the highest-precedence group.